A data scientist joining a protein design team has folders of predicted complexes and needs numbers for comparing candidates. Step 4 of binder-gauntlet, in Anthropic's `anthropics/life-sciences` repository, is scoring, pose agreement and clustering. It runs on CPU and reads `predictions/` and `backbones/`. She computes ipSAE, the interface score of Dunbrack, 2025, by running an ipSAE script over each prediction's aligned-error output. She takes ipTM and interface pLDDT from the predictors' own confidence files. Pose agreement, a comparison between the design model and each refold, is measured with DockQ or an interface RMSD. Structural clusters come from running TM-align or US-align all-against-all on the binders. The step thus yields interface scores, a pose comparison for each refold, and structural groupings of the binders.